Backstage at a regional theater, a technician has a small Bash script that starts a sandbox whenever the lighting-cue agent gets a job. The script assumes that the session credential is already in its environment, and it is not.

The setup is self-hosted Claude Managed Agents with `ant beta:worker poll --on-work`, which spawns the script for a work item. The CLI does not set `ANTHROPIC_WORK_SECRET` for that script. The value arrives on standard input, in the `secret` field of the work-item JSON, and `jq` extracts it:

```bash
ANTHROPIC_WORK_SECRET="$(jq -r '.secret // empty')"
```

The script then passes the variable into the container that it launches for this session and into nothing else. It must never echo or log the value. `ANTHROPIC_ENVIRONMENT_KEY` is no substitute, as it grants access to every session, and the worker runs on the secret alone from `ant` CLI 1.32.0.